**Does reasoning survive a mid-conversation switch to Claude Opus 5.6?**

*My router starts conversations on Claude Sonnet 5.6 and escalates the hard ones. With Claude Opus 5.5 as the target, Sonnet's thinking blocks couldn't be read. I assume Opus 5.6 has the same limitation?*

It doesn't. Thinking blocks, the content blocks that hold a model's reasoning, can be read by Claude Opus 5.6 when they come from Claude Sonnet 5.6, Claude Fable 5.2, or Claude Mythos 5.2. You're right about Claude Opus 5.5, which is unable to read blocks from those three models.

For your router, a conversation escalated from Claude Sonnet 5.6 to Claude Opus 5.6 keeps its reasoning. The same holds when a conversation arrives at Claude Opus 5.6 from Claude Fable 5.2, Claude Mythos 5.2, or Claude Opus 5.5.